**Claude's web search and code execution in the Foundation Models framework**

Claude, when called through Apple's Foundation Models framework with Anthropic's Swift package, can also search the web for current information and execute code for data analysis. Anthropic listed these abilities in its June 8, 2026 announcement of the package, in addition to handling requests that call for multi-step reasoning and code generation. The framework is Apple's native way of reaching models from Swift.